An on-call engineer is setting up a dashboard that counts failures when her service tries to resume stopped Claude responses. She wants one counter per kind of failure and needs the exact strings to match.

The beta Messages API of the Claude API defines five resumption error details objects. Each has an `error_code` field with one fixed value:

```
BetaResumptionRequestChangedErrorDetails         "resumption_request_changed"
BetaResumptionTokenCheckUnavailableErrorDetails  "resumption_token_check_unavailable"
BetaResumptionTokenInvalidErrorDetails           "resumption_token_invalid"
BetaResumptionTokenRequiredErrorDetails          "resumption_token_required"
BetaResumptionTokenUnusableErrorDetails          "resumption_token_unusable"
```

She creates five counters keyed on `error_code`. All five values start with `resumption_`, and four continue with `token_`. The exception is `resumption_request_changed`, so a filter on the prefix `resumption_token_` would miss it. `resumption_token_invalid` and `resumption_token_unusable` are distinct codes and need separate counters.